Roster agents referenced by ID are outside the reach of session overrides in a multiagent Claude Managed Agents (beta) session. Each one always runs with its own as-created configuration. Overrides supplied through `agent_with_overrides`, such as a different `model` or `system`, apply to the coordinator agent and to its `{type: "self"}` copies. A model override on the session consequently changes the coordinator and those copies while every ID-referenced roster agent keeps its model.